**Symptoms and fixes: reading the right attribute in the Anthropic Python SDK**

*`AttributeError` on `_request_id`.* The request ID identifies a Claude API call, and `_request_id` exposes it on the top-level object that a method returns. The error appears when code reads it from a nested object, or from a message assembled from a stream. For an ordinary call, move the read up to the returned object. For the streaming helper, ask the stream:

```python
with client.messages.stream(
    max_tokens=1024,
    messages=[{"role": "user", "content": "Say hello there!"}],
    model="claude-opus-5-6",
) as stream:
    print(stream.request_id)
```

*Doubt about whether an underscore name is safe to use.* `_request_id` is a public property, even though its name suggests the opposite. That status doesn't extend to its neighbors: any other `_`-prefixed property, method or module is private unless its documentation says otherwise.

*A connection failure with no obvious reason.* `APIConnectionError` means that the SDK couldn't reach the API, and its subclass `APITimeoutError` means that the request timed out. Print the exception's `__cause__` to see the underlying exception.

*Uncertainty about when a Message Batch can be read.* A Message Batch is a group of requests created through `client.messages.batches`. Its results are accessible after processing, which is signaled by `.processing_status == 'ended'`. After that, iterate over the results, and take the content from an entry whose result type is `"succeeded"`:

```python
for entry in client.messages.batches.results("batch_abc123"):
    if entry.result.type == "succeeded":
        print(entry.result.message.content)
```